**Q: The Bio-Research plugin's problem-selection skill uses a T cell that makes GLP-1 as an example. What's supposed to be wrong with that idea?**

The skill's objection is that the idea fixes two project parameters at once. Phase 2 of the Parameter Fixation Strategy, in the scientific-problem-selection skill of Anthropic's Bio-Research plugin, examines a proposed project to engineer a T cell to produce GLP-1 (glucagon-like peptide-1) for continuous supply. The first fixed parameter is the problem: improving the delivery characteristics of GLP-1 receptor agonists. The second is the solution: using an engineered T cell. According to the skill, locking both produces a poor technique-application match. The case study then reframes the project twice, fixing only one of the two each time.